Claude Desktop's renamed-folder prompt (macOS 14 or later) doesn't cover every kind of move or drive. It isn't shown when a connected folder moved to another drive or volume or to the Trash, or when the folder's drive is disconnected. It also isn't shown for a folder on a network drive or on a drive that isn't in a Mac format. Claude can't reach the folder in those cases until you connect it to the session from its new location.